**`.mcp.json` in project cloud threads**

The MCP (Model Context Protocol) servers in a repository's `.mcp.json` are not loaded by cloud threads in a Claude Code project. Cloud threads get their MCP tools from the connectors on your claude.ai account instead. Connectors are MCP servers that you connect once at claude.ai/customize/connectors. Projects, in which Claude runs tasks as parallel threads, are in public beta on Pro, Max, Ultra, Team, and Enterprise plans.